A developer shipping an MCP client cannot register it with a server that does not exist yet, and handing the job to users leaves them with manual credential management and poor UX. The Model Context Protocol (MCP) proposal SEP-991, created 2025-07-07, identified these two problems as the limitations of pre-registration, the approach in which client developers or users register a client manually with each server.